**Q: Checking my understanding: if I leave the execution identity out of my Terraform agent config, I get the same result as asking for a service account explicitly?**

Correct. In the Anthropic Terraform provider, the `execution_identity` argument of the `anthropic_beta_agent` resource sets the execution principal for runs of the Managed Agents agent, meaning the identity that those runs use. The argument is optional, and three inputs all store the default: omitting it, sending null, or sending `{"type": "service_account"}`. The nested schema offers two options, `service_account` and `aws_role`. The `aws_role` option takes a `role_arn`, an IAM role's ARN of at most 2048 characters.